The §10(b) / Rule 10b-5 securities fraud template in the claim-chart skill of Anthropic's litigation-legal plugin cites *Dura Pharmaceuticals, Inc. v. Broudo*, 544 U.S. 336 (2005) and *Stoneridge Inv. Partners v. Scientific-Atlanta*, 552 U.S. 148 (2008). Its six baseline elements, subject to controlling law, are a material misrepresentation or omission (omission actionable when there is a duty to disclose); scienter (intent to deceive, manipulate or defraud, or at minimum recklessness); connection with the purchase or sale of a security; reliance, presumed under fraud-on-the-market per *Basic Inc. v. Levinson*, 485 U.S. 224 (1988); economic loss; and loss causation.